**Re-sending a turn after a stream drops on a Claude message thread**

When a streamed reply drops partway through a turn on a message thread (a beta feature of the Claude Messages API that keeps the conversation server-side for a short time), no automatic retry follows. The application has to ask for the turn again, and it does so without supplying the messages a second time. An empty call to the send method of the SDK's message thread helper re-sends whichever turn was interrupted. With the TypeScript SDK `@anthropic-ai/sdk` 1.2.0 or later and a helper from `client.beta.messages.thread({...})`:

```typescript
const reply = await thread.send();
```